**Q: New to this. How do I push an updated version of our organization's plugin from the terminal?**

Send a multipart upload to Create Plugin Version in the Claude Enterprise Plugins API:

```bash
curl https://api.anthropic.com/v1/organizations/plugins/$PLUGIN_ID/versions \
    -H 'Content-Type: multipart/form-data' \
    -H 'anthropic-version: 2026-10-21' \
    -H "Authorization: Bearer $ANTHROPIC_API_KEY" \
    -F 'files[]=@/path/to/file'
```

The key has to be an Admin API key with the `write:plugins` scope. Name each part `files[]`, since a part called plain `files` is not read. The files must include the manifest, `.claude-plugin/plugin.json`, whose `name` has to equal the Plugin's `name`; a single `.zip` or `.plugin` archive can hold everything. This call omits the optional `anthropic-beta: ce-plugins-2026-09-01` header, so `anthropic-version` is required. Only a Plugin in a `manual` marketplace accepts uploads.